"Find all references to this struct" and "What's wrong with this function?" are two sample requests that a C or C++ developer can put to Claude in Claude Code. Both come from a Claude plugin marketplace listing, which says they are possible because the plugin gives Claude access to enhanced code understanding. The plugin in question is Clangd LSP, an integration of the official LLVM/Clang language server, clangd, which has to be installed separately on the user's system.